**How much scheduling slack does Anthropic's clinical-trial-protocol skill allow around each visit?**

The skill, part of the anthropics/healthcare repository, sets visit windows for its Schedule of Activities, the procedures-by-visit table in Section 1.3 of the protocol. A window states how many days a visit may fall on either side of its target date. The values are:

- Screening: ≤28 days
- Baseline: Day 1
- Early visits: ±1-3 days
- Mid visits: ±3-7 days
- Late or monthly visits: ±7-14 days
- Follow-up visits: ±14-28 days

After baseline, the windows widen as the study goes on, from a few days at early visits to as much as 28 days in follow-up.